To remove an entire chat for good, together with every message and file associated with it, Anthropic's Compliance API needs one DELETE request that identifies the chat. There is no way to reverse the result, since the operation is destructive and permanent. The request puts the chat's ID in the `claude_chat_id` position of the path, and the endpoint is called Delete chat:

```http
DELETE /v1/compliance/apps/chats/{claude_chat_id}
```